**Q: Our build machines are a mix, some Linux, a couple of Macs, and one Windows box. My understanding is that Claude Desktop's SSH sessions can target all three. Correct?**

That's correct. For an SSH session in the Code tab of Claude Desktop, the remote machine can run Linux, macOS, or Windows, according to Anthropic's changelog. An SSH session runs Claude Code on a remote machine you manage, so each of those three operating systems is a supported place for it to run. The limit to remember concerns trust: Claude Code signs in and runs commands on the remote machine as you, so the feature is meant for machines you trust.